Students who lack access to advanced educational resources are the subject of a statement quoted in Anthropic's case study on personalized assessment feedback in India: "AI tools like Claude give us a way to reimagine learning for students who do not have access to advanced educational resources." The speaker was a co-founder of the education nonprofit that the case study profiles, Madhav Chavan of Pratham International.